**Porting group scripts from raw HTTP to the Anthropic Python SDK**

A team that manages Claude Enterprise (claude.ai) groups with hand-written Admin API requests can map each one to an SDK method. Every path begins with `/v1/organizations/rbac_groups`, and every method sits in the SDK's beta namespace, under `client.beta.organization.rbac_groups`.

| HTTP request | Method | Scope |
| --- | --- | --- |
| `GET /{rbac_group_id}` | `retrieve` | `read:rbac_groups` |
| `POST` on the base path | `create` | `write:rbac_groups` |
| `POST /{rbac_group_id}` | `update` | `write:rbac_groups` |
| `DELETE /{rbac_group_id}` | `delete` | `write:rbac_groups` |
| `GET /{rbac_group_id}/members` | `members.list` | `read:rbac_groups` |
| `POST /{rbac_group_id}/members` | `members.add` | `write:rbac_groups` |
| `DELETE /{rbac_group_id}/members/{user_id}` | `members.remove` | `write:rbac_groups` |

Begin the port with `retrieve`. Given an ID with the `rbac_group_` prefix, it returns that one group, and the `source_type` field says whether the API may modify it (`direct`) or only read it (`scim`, owned by the identity provider).

The removal call is where a mechanical translation goes wrong. Its URL names the group before the user, yet the Python method takes the user as its positional argument and the group as the keyword `rbac_group_id`. Adding works the other way round, with the group positional and `user_id` as the keyword.

```python
client = anthropic.Anthropic()

group = client.beta.organization.rbac_groups.retrieve(
    "rbac_group_01UvWxYzAbCdEfGhIjKlMn"
)

if group.source_type == "direct":
    client.beta.organization.rbac_groups.members.add(
        group.id, user_id="user_01AbCdEfGhIjKlMnOpQrSt"
    )
    client.beta.organization.rbac_groups.members.remove(
        "user_01AbCdEfGhIjKlMnOpQrSt", rbac_group_id=group.id
    )
```

This snippet both reads and writes, so its Enterprise Admin API key must be able to read groups and must carry `write:rbac_groups`.